**I figured the customer's copy of a no-drawing estimate would be stamped "ROM" so they know it's rough. Does quote-build do that?**

No, it keeps that term off the customer's copy. For a path A line, meaning one priced from text specifications with no drawing, the quote-build skill in the Claude for Manufacturing plugin titles the customer document "Budgetary estimate" and says nothing about how the price was estimated. It leaves out "ROM", "rough order of magnitude", text specs, path, model, hours and basis. The outbound check rejects those terms inside the `=== CUSTOMER QUOTE — SENDABLE ===` block, just as it rejects any other basis label. The ROM label appears on the internal sheet.